Prompt injection, harmful content, and leaks of sensitive data are the three things one Claude Compliance API integration scans for in an organization's Claude chats. Collection and monitoring of the chat activity happen automatically, and whatever turns up is tied to wider security signals by way of SIEM and XDR tooling. The vendor behind it is TrendAI, which has a setup guide. Claude Enterprise supplies conversation content through the API once the Primary Owner enables it, whereas Claude Platform does not expose prompts or responses this way.